Twenty-four hours is how long a user has to download a claude.ai data export, such as one requested for import into Claude Desktop on third-party (3P). After the user clicks **Export** in claude.ai's privacy settings, claude.ai sends a message titled "Your data is ready for download" once the export is finished. The time limit applies to the download link in that email, which stops working when it expires.